To describe a tool's inputs to Claude when you write the tool loop by hand in Go, you spell out the schema as nested maps and skip struct tags entirely. Each key names an input, and its value states the type. In the Anthropic Go SDK (`github.com/anthropics/anthropic-sdk-go/v2`), that map becomes the `Properties` of an `anthropic.ToolInputSchemaParam`, which is the `InputSchema` of an `anthropic.ToolParam`.

```go
props := map[string]any{
    "a": map[string]any{"type": "integer"},
    "b": map[string]any{"type": "integer"},
}
addTool := anthropic.ToolParam{
    Name:        "add",
    Description: anthropic.String("Add two integers"),
    InputSchema: anthropic.ToolInputSchemaParam{Properties: props},
}
```